**What can the Zoho Projects connector for Claude look up?**

The listing in the Claude marketplace names four reading abilities for the Zoho Projects MCP connector. It can retrieve project data, track progress, identify tasks and milestones, and access time-tracking information. In practice, that covers questions such as how far along a project is, which tasks and milestones it contains, and what time has been recorded. These lookups are distinct from the connector's ability to make changes: creating, updating, assigning and managing projects, tasks, milestones and time entries is also possible, but the listing makes that conditional on the required permissions.